**`messages[-3:]` behind the compaction block**

`messages[-3:]` selects the previous exchange and the current user message in Anthropic's Python example for keeping turns under threshold compaction (Claude API, beta). The new history is an `assistant` message holding only the `compaction` block, then those messages, cleaned of thinking blocks as `preserved_messages`. Async tools add two exceptions: a call still running at the block, or a kept `tool_result` answering a call from before the kept messages. In those cases, keep the original list, append the response and continue.

```python
messages_after_compaction = [
    {"role": "assistant", "content": [compaction_block]}
] + preserved_messages
messages.clear()
messages.extend(messages_after_compaction)
```